The elapsed-time changes for Claude agents, meaning a time-matters instruction and the elapsed time shown on every request, did not save the same amount everywhere Anthropic tried them. A single Claude Opus 5.5 agent at `medium` effort took 47% less time and cost 60% less on the typical (median) DRACO research task. The typical HLE task took 14% less time, and the typical task in an internal physics set took 7% less. Setting effort to `low` saved more time and cost than these changes and lost more score.